**If I want client emails saved on an itinovo booking, I assume Claude finds them through my mailbox's own connector. Is that correct?**

That's correct. The `log-client-emails` skill of the itinovo CRM plugin, listed in the Claude marketplace, works with emails that are found using the mailbox's own connector. The mailbox can be Outlook, Gmail or another one. The skill takes the emails exchanged with a booking's client and records them in that booking in itinovo, the CRM for travel agencies, tour operators and DMCs. The aim is for the booking's Communications tab to hold the whole history.